**What a waiting `spawn-runner` hook leaves behind**

When the hook that provisions Claude Code on-demand runners keeps waiting until `--hook-timeout` (60 seconds by default) runs out, a `timed out after` line is written to the orchestrator's log. Ten consecutive requests ending like this turn the session from **Queued** to **Failed** in the self-hosted environment, a public beta feature of Team and Enterprise plans. The session's spawn error is the tail of the hook's stderr. With empty stderr, it states the timeout in milliseconds: `spawn-runner hook timed out after 60000ms`.